Gareth is retiring an old deployment pipeline and tries to tear down its Anthropic access rule, but Terraform refuses to remove it.

The refusal comes from `deletion_protection` on `anthropic_federation_rule`, the resource in the Anthropic Terraform provider (public beta) that binds an external OIDC identity to Anthropic. The argument defaults to `true`, so it is active even though Gareth never wrote it. While it is on, Terraform refuses to destroy or replace the federation rule. Either action archives the rule, and an archived rule rejects token exchange.

Removal takes two steps in order. Gareth first adds this line to the rule and applies that change:

```terraform
deletion_protection = false
```

Once that apply has gone through, he can destroy the rule. Replacing a rule, for example by changing `issuer_id`, follows the same sequence.